A stack, in a measured latency search on a Claude API workload, is several latency changes layered on a configuration of model, effort and thinking. It counts only after that exact configuration has been measured. Separate measurements of its parts do not qualify it, and neither does a measurement of the same changes on a different model, which serves only as an estimate.